A math interventionist has two recurring troubles with quick quizzes. When the numbers are large, her students get lost in the arithmetic before they reach the idea. When the numbers are tiny, they count on their fingers and get the right answer anyway.

Anthropic's `k12-check-for-understanding` skill, which builds a 1–3 item formative check for a math standard, has one rule covering both. It tells Claude that number values stay in the range the standard and the grade expect. The reasoning runs in both directions: above that range "a conceptual check becomes an arithmetic obstacle course," and below it "a student can just count." For the interventionist's quizzes, the numbers in each item are set by the standard and the grade the items are written for.